The implementation workflow in Anthropic's plugin-dev hook-development skill ends with four steps for a Claude Code plugin's hooks. Step six validates the configuration:

```bash
scripts/validate-hook-schema.sh hooks/hooks.json
```

Step seven tests the hooks with `scripts/test-hook.sh` before deployment. Step eight tests them in Claude Code with `claude --debug`, and step nine documents the hooks in the plugin README.